**`directory_connector` and `resolved_by`**

`directory_connector` and `resolved_by` are the two nested objects in the example 200 response of the Claude API's Get Connector Request endpoint, part of the beta Connectors API for Claude Enterprise organizations. `directory_connector` holds `id`, `description`, `directory_url`, `name`, `type` and `url`, with `type` set to `"directory_connector"`. `resolved_by` holds `email_address`, `name`, `type` and `user_id`, with `type` set to `"user_actor"`. The `id` inside `directory_connector` is the value by which the Connector Request is addressed.